**The `settings` input and environment variables**

`settings` is the input through which the Claude Code Base Action (`anthropics/claude-code-base-action`) receives custom environment variables. The value is JSON containing an `"env"` object, whose keys are variable names. For the prompt "Deploy to staging environment", the README's example sets three variables:

```yaml
settings: |
  {
    "env": {
      "ENVIRONMENT": "staging",
      "API_URL": "https://api-staging.example.com",
      "DEBUG": "true"
    }
  }
```